**Q: My project folder has a stray `id_rsa copy` and a `kubeconfig (1).yaml`. If I run `/ultrareview` in Claude Code, do duplicates like these get uploaded because their names don't match the originals?**

On Claude Code 2.1.280 (September 22, 2026), they stay local. That release improved `/ultrareview` uploads so that renamed copies of key files also remain on your machine, and `id_rsa copy` and `kubeconfig (1).yaml` were the two examples it gave. Because the handling of renamed copies arrived in 2.1.280, check your installed release with `claude --version` before relying on it.